A scheduled deployment on a self-hosted Claude Managed Agents server runs an agent at set times and can depend on other objects, such as a vault. If one of these is archived or missing, the server refuses the run and pauses the schedule. To diagnose it, use the server API key to list the runs that have errors, then use each error to fix the scheduled deployment.